Half price on all token usage is available on the Claude API when a workload can wait for its answers. A developer who has many Messages API requests and no need for an immediate reply can submit them together for asynchronous processing, paying 50% of the standard rates. The feature that offers this trade is the Message Batches API, reached with `POST /v1/messages/batches`.